**Q: Every time Claude Fable 5 over-elaborates in a new way, I add another rule. We're up to four. Is there an end to this?**

There is. Instruction following in Claude Fable 5 is strong enough that a brief instruction steers most behaviors, so you don't have to name each one. Left un-steered, and especially at higher effort (the intelligence, latency and cost setting), Claude Fable 5 can survey options it won't pursue, explain root causes at length, produce heavily structured PR descriptions and write comments that narrate the next line. One short brevity instruction is as effective as listing those patterns separately. Replace your four rules with a compact request that opens with "Lead with the outcome" and asks it to drop details that wouldn't change the reader's next move.